**Q: I know my agent's deliverables end up in `/mnt/session/outputs/`. What about the opposite direction, getting my input documents in front of it?**

That takes two steps in Claude Managed Agents (beta): upload the files, then mount them in the session's sandbox. Once they are mounted, the agent can read and process them there. If you want the agent to summarize a set of meeting notes, for example, you upload the notes and mount them so that they are available in the sandbox.

Output travels another way. The agent writes its deliverables to `/mnt/session/outputs/` inside the sandbox, and you retrieve them by listing files through the Files API with the session ID as `scope_id`, then downloading them by ID. That filtered list request needs the `managed-agents-2026-04-01` beta header.